**I thought virtualization was a hard requirement for Cowork-style tasks on Linux. My machine doesn't have it set up. Am I locked out of unified Claude?**

No. With unified Claude in Claude Desktop on Linux (beta), tasks run in the cloud, so virtualization is optional. You need it for one purpose only: letting Claude run commands on your own computer. Without it, cloud tasks are still open to you, but local commands are not. The other Linux requirements for Claude Cowork and Unified Claude remain in place either way: about 25 GB of free disk space for the workspace image and at least 8 GB of RAM. Cowork itself is available on the paid plans, which are Pro, Max, Ultra, Team and Enterprise.